**A subagent finished its job, vanished from my task list, and now I want to ask it a follow-up. Is it gone for good?**

No. Claude Code 2.1.319 added a row named "Earlier in this session" to the `/tasks` command. That row lists subagents that have finished. From there you can reopen one and send it a message, even after it has left the list. Restarting doesn't take the option away either: a finished subagent can still be reopened and messaged after you restart. So run `/tasks`, open "Earlier in this session" and pick the subagent you want to talk to.